A research-notes service written in Go calls Claude Opus 5.6 through the Claude API. A few responses end unexpectedly, yet the error handler never fires, and the developer can't tell from the logs what happened.

One cause to check is a safety classifier stopping the model. In that case the API returns a normal response whose stop reason is `stop_reason: "refusal"`, so code that only watches for errors misses it. If the refusal has a category, a field names it, and the spelling depends on the SDK language:

| Language | Field |
| --- | --- |
| Default API name | `stop_details.category` |
| Java, PHP | `stopDetails.category` |
| C#, Go | `StopDetails.Category` |

The Go service should inspect the stop reason on successful Claude Opus 5.6 responses and log `StopDetails.Category` for refusals. Its code must also cope with a refusal that carries no category.